**What the "Preserved thinking" page answers**

The "Preserved thinking" page on Claude Platform answers a specific question: why can a request fail with a 400 error when earlier turns were edited and thinking blocks are sent back to Claude? Thinking blocks are the portions of prior responses that hold the model's thinking. The page is listed among the references for Claude Opus 5.6 and lives at https://platform.claude.com/docs/en/build-with-claude/preserved-thinking.